# Decision guide: leaving Claude Code unattended near dangerous removals

A critical-path removal is a deletion that Claude Code treats as dangerous, for example `rm -rf ~`. Before you walk away from a session, match your setup to its default outcome.

**You run `auto` or `bypassPermissions` in the terminal.** In v2.1.281 and later, the approval prompt can count down for two minutes. If nobody responds, the command is denied and Claude is told what to do instead, so work continues. A single keypress while the prompt is open cancels the countdown and leaves the prompt waiting. After the third unanswered expiry in a session, the prompts stop and those removals are denied immediately, until a new message restarts the count. Choose this when you want progress without supervision, and keep `bypassPermissions` to isolated containers and VMs.

**You use in-process teammates or background subagents.** In `bypassPermissions` mode their prompts have no countdown, so expect to answer them. In `auto` mode such removals are denied when the classifier model doesn't decide them.

**You leave the session in `plan` mode.** It asks for your approval by default. It behaves like `auto` only when the classifier reviews commands during planning and no bypass permissions are available.

**You script a `-p` run or an Agent SDK session in `bypassPermissions` mode.** Provide a `--permission-prompt-tool` or a `canUseTool` callback if you want something to rule on each removal. Lacking both, or under `--permission-prompts none`, the removal is denied unless a `PermissionRequest` hook allows it.

**You use the Desktop app or the VS Code chat panel in `bypassPermissions` mode.** Denial is the default, again unless a `PermissionRequest` hook allows the removal.